# Version reference for Claude Code status line fields

A Claude Code status line script receives session JSON on stdin and prints the bar at the bottom of the interface. Several fields depend on the Claude Code version.

| Version | What it affects |
| - | - |
| v2.1.251 | Minimum for `rate_limits.spend_limit` and for `prompt_cache` |
| v2.1.260 | Minimum for `prompt_cache.last_miss_cause` and `prompt_cache.miss_causes` |
| v2.1.284 | Minimum, on both Claude Code and the gateway, for `used_usd`, `limit_usd` and `period` |
| v2.1.295 | Before it, those three fields stayed absent if `CLAUDE_CODE_DISABLE_NONESSENTIAL_TRAFFIC` was set, which turned off the request that fetches them |
| v2.1.336 | Before it, `context_window.used_percentage` was a percentage of `context_window_size` |

Meeting the version is not always enough.

`spend_limit` describes the limit that applies to you behind a Claude apps gateway with spend limits, and it appears after the session's first API response. Within it, `used_usd` and `limit_usd` are in US dollars and `period` is `daily`, `weekly` or `monthly`. The gateway estimates `used_usd` from token counts, so it isn't a billed amount. All three remain optional, since the percentage reaches the script first. Read each one with a fallback like `jq -r '.rate_limits.spend_limit.used_usd // empty'`.

`prompt_cache` is computed from the cache token counts in API responses and therefore works on every provider. It appears once the main conversation has its first API response and ignores subagent requests. Its `last_miss_cause` gives the likely cause of the last miss, `miss_causes` counts the session's diagnosed misses by those cause names, and `last_miss_at` (epoch seconds) is `null` while there are no misses.

From v2.1.336, `used_percentage` in a local session is `total_input_tokens` as a share of your auto-compact window, or of `context_window_size` when auto-compact is off.